RailCore, the Indian Railways connector listed in the Claude marketplace, has six tools concerned with seats, fares and PNRs, a PNR being the reference number of a booking:

```
check_seat_availability
find_confirmed_seats
get_fare
check_pnr_status
track_pnr
stop_tracking_pnr
```

The first three names deal with seats and fares, and the last three deal with checking a PNR and starting or stopping its tracking.